**What data does the Noibu plugin give Claude access to?**

The Noibu plugin connects Claude directly to an online store's session, error, and conversion data, and it makes that connection through Noibu. It appears in the Claude plugin marketplace and is built for ecommerce, so the data in question belongs to a store. Those three categories are the store data that the plugin's listing names. The listing also describes a second kind of connection: beyond the store's own data, the Noibu plugin links Claude to marketing, support, and commerce platforms.